**Q: We've always treated a bid that says nothing about our quality clauses as having accepted them. The claude-for-manufacturing plugin does the same, doesn't it?**

No. Its supplier-bid contract records silence on the clauses as `quality_clause_acceptance: not_stated`, and the `supplier-quote-request` comparison displays that as "not stated", never as accepted. If the skill makes a recommendation that relies on such a bid, the recommendation has to say so. The rule follows a principle running through the contract: each value is what the supplier actually stated, and a bid that said nothing about the quality clauses has not accepted them. Example Metalworks' off-format bid in the contract's worked example carries `not_stated`, and "quality clause acceptance" appears in its `fields_missing` list.